Two product managers compare the privacy results they got back from legal. One feature was marked PROCEED and the other PIA REQUIRED, and they want to know what each label means for their release dates. Both labels come from the use-case-triage skill in the privacy-legal plugin, published in Anthropic's anthropics/claude-for-legal repository. PROCEED means no PIA (privacy impact assessment) is needed and standard safeguards apply, so the first manager still keeps those safeguards in place. PIA REQUIRED means an assessment is needed before or alongside deployment, so the second manager has to plan for that assessment either ahead of the launch or in parallel with it. In the second case the skill offers to continue into PIA generation. Either label is a draft for attorney review.